**Q: Hi, hobby developer on a tight budget here. If I let Claude read webpages through the API, do I pay extra each time it opens one?**

No. The web fetch tool, which lets Claude retrieve the full content of webpages and PDF documents, is available on the Claude API at no additional cost. What you pay is the standard token cost for the fetched content that becomes part of the conversation context.

Your spending therefore depends on how much content comes back. An average 10 kB webpage is about 2,500 tokens, while a 500 kB research paper PDF is about 125,000 tokens. On a small budget, set the tool's `max_content_tokens` parameter to guard against accidentally pulling in something large.